Hikers using a trail-planning chat sometimes see the word "undefined" in the middle of Claude's streamed answers. The app's handler assumes that every incremental update holds readable text.

In a Claude Messages API stream, incremental updates are `content_block_delta` events, and the `type` inside `delta` says what each one holds:

| Delta type | Content | Field |
| --- | --- | --- |
| `text_delta` | Text | `text` |
| `input_json_delta` | Partial JSON strings for a `tool_use` block's input | `partial_json` |
| `thinking_delta` | Thinking | `thinking` |
| `signature_delta` | The last delta of a `thinking` block | `signature` |

The handler should branch on that type. Only `text_delta` pieces go into the chat bubble. Pieces of `input_json_delta` build the arguments of a tool call. A `thinking_delta` carries a summary when the thinking `display` value is `"summarized"` and an empty string when it is `"omitted"`. The `signature` must be kept with its thinking block.